**Is a transcript gone for good when the Compliance API says captured content is unavailable?**

Usually not. The 503 `overloaded_error` with the body "Captured content is temporarily unavailable. Try again shortly." means that the transcript content of a local session (one that ran on a user's machine) cannot be returned at this moment. In most cases the condition is transient. Retry with exponential backoff and leave your `page` cursor where it is, since the failed call delivered no data.

One exception matters. If the organization uses a customer-managed encryption key and that key cannot decrypt the content, the messages endpoint returns the same body, and it keeps doing so for as long as the key cannot be used. Retrying will not clear that case.